# Worked example: a Claude Enterprise invite with RBAC groups

An administrator at a Claude Enterprise organization wants a new colleague to join with the `managed` role and to land in one RBAC (role-based access control) group. The Claude API's beta Create Invite endpoint, `POST /v1/organizations/invites`, invites a user by email and can carry both settings in a single request.

**Scopes come first.** Claude Enterprise organizations accept two roles on an invite, `user` and `managed`. Inviting someone as `managed` needs the `write:rbac_groups` scope on top of `write:members`. The group list has its own requirement: a non-empty `rbac_group_ids` array is accepted only for a Claude Enterprise organization with RBAC groups, and only from a key that carries `write:rbac_groups`. An invite with the `user` role and a non-empty group list therefore needs that scope too.

**The request.** With the group's ID in the shell variable `GROUP_ID`, the administrator runs:

```bash
curl https://api.anthropic.com/v1/organizations/invites \
    -H 'Content-Type: application/json' \
    -H 'anthropic-version: 2026-10-21' \
    -H "Authorization: Bearer $ANTHROPIC_API_KEY" \
    -d "{
          \"email\": \"user@example.com\",
          \"role\": \"managed\",
          \"rbac_group_ids\": [\"$GROUP_ID\"]
        }"
```

The array has one entry here, and its limit is 100.

**The result.** The call returns a `BetaOrganizationInvite` object whose own `rbac_group_ids` field shows the group IDs recorded on the invite. The groups are assigned to the colleague when the invite is accepted, not when it is created. An invite with no groups recorded shows `[]` in that field.